Amazon Bedrock was the route by which Cox Automotive accessed Claude models. Cox Automotive was a long-time AWS customer, and Anthropic's case study reports that this route significantly streamlined the company's generative AI deployment. Ben Flusberg, its Chief Data Officer, put it this way: "Integrating Claude through our established technology infrastructure made everything easier."